**Why do I get a 400 when I enable citations and ask Claude for JSON that follows my schema?**

Those two features can't share a request. JSON outputs, set through `output_config.format`, hold Claude's response to strict JSON schema constraints. Citations work by interleaving citation blocks with the response text, and that mixed structure conflicts with the constraints. The Claude API rejects the combination with a 400 error.

Web search behaves differently, and the difference is easy to miss. A JSON outputs request that uses web search goes through without an error, but the JSON that comes back carries no citations. Web search is a server tool, so read that JSON from the last `text` block of the response, because an earlier block can hold text written around the tool call.